The **Test connection** button in Claude Desktop on 3P with Amazon Bedrock depends on the app's Claude Code runtime when the credential is in-app AWS sign-in or a named AWS profile, because the test request goes through that runtime. If the app is still downloading the runtime, the test reports that it cannot run. The remedy is to wait a moment and then try the test again.